**My research agent needs to open fifty-plus web pages per question, and I'm worried all that text will swamp the context. How does Anthropic's example cope?**

It uses programmatic tool calling. In the Claude Cookbook's agentic search loop on the Messages API, Claude calls the `web_search` and `web_fetch` tools from inside code execution: it writes search code, and that code runs in the sandbox and makes the calls. The design keeps 50+ page fetches from flooding the context window. In a transcript from the notebook, the tool activity shows up as `code_execution` calls and their results. To run the loop you need an Anthropic API key with access to the `web_search`, `web_fetch` and `code_execution` server tools, Python 3.11+ and `anthropic` 0.111.0 or later.